**Apollo or web research: the two sourcing paths in lead-finder**

The lead-finder skill in Anthropic's Small Business plugin, kept in the anthropics/knowledge-work-plugins repository, builds lists of look-alike companies, meaning companies that match the customer profile the business owner is targeting. It has two ways to build such a list, and each is meant to produce a real one.

| | Apollo path | Web research path |
|---|---|---|
| When it applies | Apollo is connected | Apollo is not connected |
| Standing | The primary path | Not to be treated as degraded output |
| Method | Filter on the profile dimensions, then pull contacts and signals in the same pass | Work through directories, registries and other listings |
| Character | Driven by filters | Slower and smaller, often higher quality per row |

On the Apollo side, the skill's sourcing guide ranks its filters in rough order of value for this segment. Industry and sub-industry come first, then employee count band, location radius from the owner, technologies in use where they indicate fit, recent hiring activity, and finally funding or ownership change.

Web research begins from a set of general sources. The guide calls industry association member directories usually the single best source. It also lists state and county business registries and license lookups, chamber of commerce member lists, review platforms filtered by category and geography, LinkedIn company search, and local news covering expansions, openings and awards.

The guide explains the quality advantage of the slower path simply: each company on a web-researched list was actually looked at. For that reason Claude is told not to regard a list built without Apollo as degraded output.